**Can I skip uploading and just point a Claude Managed Agents session at a path on my laptop, like `./data.csv`?**

A session's file resource refers to an uploaded file by ID, so the upload comes first. Send the local file to the Files API, and keep the ID that comes back. With the Python SDK, where `client` is your API client:

```python
file = client.files.upload(file=Path("data.csv"))
print(f"File ID: {file.id}")
```

The value in `file.id` is what you later pass as `file_id` when mounting the file in the session's sandbox. Claude Managed Agents is in beta (header `managed-agents-2026-04-01`). This step doesn't apply on Amazon Bedrock, where sessions receive files without going through the Files API.